**Adapting `ClaudeOrchestratorAbsent` to your setup**

`ClaudeOrchestratorAbsent`, the orchestrator-down alert for on-demand runners in Claude Code self-hosted environments (public beta on Team and Enterprise plans), contains a namespace matcher that you must adjust:

```text
absent(claude_code_self_hosted_orchestrator_connected{namespace="claude-runners"})
```

Swap `claude-runners` for the namespace the orchestrator runs in, and copy the alert once for each further namespace that runs an orchestrator. Targets without a `namespace` label need the matcher removed. A Prometheus server that doesn't scrape the orchestrator should not have the alert in its rule files. Skipping either of those last two steps makes the alert fire after 5 minutes and stay on.